Setting up a C# file to submit message batches to Claude takes two steps in the Anthropic C# SDK: import the namespaces, then construct a client. A full program that polls with `Task.Delay` and filters content with LINQ also brings in the standard `System` namespaces shown here. The SDK's own imports for the Message Batches API are `Anthropic`, `Anthropic.Models.Messages` and `Anthropic.Models.Messages.Batches`, and the client line is `AnthropicClient client = new();`.

```csharp
using System;
using System.Linq;
using System.Threading.Tasks;
using Anthropic;
using Anthropic.Models.Messages;
using Anthropic.Models.Messages.Batches;

AnthropicClient client = new();
```